A security reviewer, Olu, is rating the risks of a lab server that has no desktop session. The team tells him that the testing tool's credentials are encrypted on disk and asks him to mark the item as solved.

The tool is the MCP Inspector (v2), and what the team describes is its file secret store, the `secrets.json` file. That store exists for machines without an OS keychain, and it is weaker than a keychain. Keeping secrets in it should be treated as a moderate risk even when the file is encrypted.

The reason is that encryption does not help against root or against code running as the Inspector's own user. Olu can therefore log the item as moderate. If that level is not acceptable, the team should use an OS keychain or set `MCP_INSPECTOR_SECRET_STORE=memory` and re-enter secrets each session.